Anyone who wants to share a scientific or engineering use case for the Model Context Protocol (MCP), or to take part in technical discussion about one, can start on the MCP Contributors Discord. The channel to join is #scientific-computing-ig. How often the working sessions happen and how long they last has not been set yet in the charter. The channel and the sessions belong to the MCP Scientific Computing Interest Group.